A `session.status_idle` payload in Claude Managed Agents looks like this:

```json
{
  "id": "sevt_456",
  "processed_at": "2026-04-07T04:27:43.197Z",
  "stop_reason": {
    "event_ids": [
      "sevt_123"
    ],
    "type": "requires_action"
  },
  "type": "status_idle"
}
```

Besides its ID, timestamp and type, the event has a `stop_reason` object. That object elaborates on why the session stopped and on the type of further action required from the user. Here its `type` is `requires_action` and its `event_ids` array contains one event ID, `sevt_123`.